The metric that counts permission prompts shown in a Claude for M365 conversation is sent to Anthropic with layout details. It says how tall the add-in's pane and the conversation are, each as one of a few pixel ranges, how much of the prompt's heading and buttons is in view, and how the buttons are laid out. It also says whether the prompt is of a more sensitive kind: one that shows a tool's input, carries a security warning, or lists a destructive or security-flagged operation or a search of the mailbox. All are fixed values, never the prompt's text.